**Is Resumable Messages GA, and what header does it need?**

*I assumed Resumable Messages on the Claude API was generally available, so I wasn't planning to send anything special.*

It isn't generally available. Resumable Messages, which lets a long response pause and finish in a later request through a resumption token, is in beta. Requests use this beta header:

```
anthropic-beta: resumption-2026-10-08
```

As a beta feature, it is provided under your agreement with Anthropic, for example the Commercial Terms of Service, together with the Beta Services section of the Service Specific Terms. If you use an SDK auto-resume helper, such as `BetaAutoResumeMiddleware` in Python, the SDK sends the `resumption-2026-10-08` header for requests made through `client.beta.messages`.